A veterinary clinic booking service treats upgrades as reversible: install the new release, watch it for a week, and return to the old one if something breaks. With self-hosted Claude Managed Agents, one event can close that path.

Dynamic workflows (beta) let an agent write a script that starts many agents, which the server executes as a workflow run. Once the first run has happened, even if it failed, releases from before dynamic workflows cannot start on that database. Rolling back to one then requires restoring a backup made before the run, and every later change is lost.

The feature is on by default, and an agent of multiagent type `multiagent_20261001` can start a run without being asked. To keep the rollback option during the trial week, the team prevents a first run by turning dynamic workflows off in the settings file:

```yaml
workflows:
  enabled: false
```

The change must then be applied.